**Before and after: three Compliance API changes compared**

The Compliance API changed in three places between September 24 and September 28, 2026. Two of them concerned the Activity Feed, which returns recorded activities, and one concerned the local session endpoints.

| Item | Before | After | Date |
|---|---|---|---|
| `filename` and `title` on file, project document, and artifact activities | Held the name or title | Always empty or omitted | September 24, 2026 |
| Actor on memory activities from Anthropic's bulk migration off the legacy memory experience | `user_actor` for the user who owns the memory | `system_actor` with `service` set to `memory-migration` | September 28, 2026 |
| Local session endpoints for Claude for Microsoft 365 | Beta | Out of beta | September 24, 2026 |

The two feed changes treated history in opposite ways. The removal of names reached backward: an activity recorded in August also came back without its file name, project document name, or artifact title. The actor change did not reach backward. Migration activities that were already recorded kept their `user_actor`, so a feed read across September 28 can show both labels for the same migration.

Names remained available by another route. A Compliance Access Key with the `read:compliance_user_data` scope could look up a name or title using the ID on the activity.

The third row had a defined scope. It covered sessions in Excel, PowerPoint, Word, and Outlook, which carry `product_surface` values beginning with `office_agents`.